Code freeze has begun at a ticketing company, and the release manager wants Claude to keep reading `acme/checkout` without writing to it. A script sends only the read-only list with that repository added, and the request is refused.

The Claude Tag API (beta, restricted to Claude Enterprise organizations) has a rule for this case. When Update Bundle Repositories receives only one list, an added entry can't cover a repository that the Claude Tag Bundle holds in the other list. The Bundle still has `acme/checkout` in its write access list.

Moving a repository takes both lists in one request. If the Bundle also writes to `acme/site` and has no other read-only entries, the body is:

```json
{"repositories": ["acme/site"], "read_only_repositories": ["acme/checkout"]}
```

Include every entry to keep, since each list sent replaces the stored one.